Profile or helper-script credentials are the preferred choice in Claude Desktop on 3P for any provider that supports them. A fixed bearer token for inference is also an option in the Bedrock settings, entered as a string from version 1.2581.0 onward, though it cannot be set through the Admin Console. That static token appears in the app under the name "AWS bearer token" and is configured with `inferenceBedrockBearerToken`.